**Q: What does Clay consider its moat?**

A: Being self-improving. Kareem of Clay said in "The Claude Code guide for startups" (August 20, 2026), "I think the moat for any company right now is that it needs to be self-improving." He called Clay a "self-learning revenue engine": the more a customer uses it, the more Clay knows who that customer's best customers are, what to say, and what has and hasn't worked, all of which changes over time. On competition, he said the race is about "whoever can get to the distribution fastest," since helping each customer is what lets a company self-improve.